A developer building a recipe-suggestion app has one catch-all handler around every Claude API call. Whether the kitchen tablet lost Wi-Fi or the account hit its monthly spending ceiling, users see "Something went wrong," and the logs are no more helpful.

The Claude API SDKs let code separate failures at four levels of specificity. The narrowest is a single error code, such as `enforced_spend_limit_reached` for the monthly spend cap. Next is an HTTP status, such as any 429. A third level covers connection failures, where no response arrived at all. The last level takes every other error response.

In the Python SDK, the recipe app would use `anthropic.EnforcedSpendLimitReachedError`, `anthropic.RateLimitError`, `anthropic.APIConnectionError` and `anthropic.APIStatusError` for those four levels, each with its own message. These patterns need the latest version of the SDK, so the developer should upgrade before rewriting the handler.